An MCP group without written boundaries can drift into work that belongs to another group. To prevent this mission creep, a Model Context Protocol Working Group or Interest Group records three things in its charter: the responsibilities it holds, the matters it does not handle, and the other groups whose work overlaps with its own and how. These appear under the labels In Scope, Out of Scope and Related Groups, and together they form the Scope section of the charter template in SEP-2149, a Final process proposal created on 2025-01-15.